Thinking is a Claude feature that lets the model spend more time breaking down problems, planning solutions and exploring different approaches before it responds. In the Claude app it is a separate setting from effort, and the two can be combined. The effort level governs how thorough Claude is with every response. The thinking toggle governs something else: whether Claude works through its reasoning in an expandable section ahead of the answer.